**Q: Altitude levels in the bio-research plugin's Decision Tree Navigation skill: how many, and what are they?**

Four. Anthropic's Decision Tree Navigation skill, nicknamed "The Altitude Dance," uses altitude to describe how far a researcher steps back from the work:

- **Level 1 (Ground Level):** doing the work, troubleshooting and optimizing.
- **Level 2 (Strategic Altitude):** asking "What did we learn? What should we do next?"
- **Level 3 (Field Altitude):** asking how the work fits in the broader landscape.
- **Level 4 (Career Altitude):** asking "Is this the right use of my finite time?"

The view widens with each level, from hands-on work to the project's direction, then the field, then the researcher's own career.